**`permissions.deny` in Claude Code managed settings**

`permissions.deny` in an administrator-deployed `managed-settings.json` lists actions that Claude Code denies on every machine the file reaches. The three rules below deny curl commands and deny reads of the project's `.env` file and secrets folder. Each kind of rule has a limit. `Bash(curl *)` matches commands only as Claude writes them, and the `Read` rules cover only the file tools and the file commands that Claude Code recognizes.

```json
{
  "permissions": {
    "deny": ["Bash(curl *)", "Read(./.env)", "Read(./secrets/**)"]
  }
}
```